**Does Claude's advisor tool add round trips?**

*Advisor tool: one HTTP request or several? Trying to work out whether my client loop changes.*

Normally one. With the advisor tool (beta) on the Claude Messages API, the executor model's call, the server-side run of the advisor model it consults, the returned advice and the executor's continued output all take place inside a single `/v1/messages` request. Your application makes no extra round trips for the consultation. There is one exception to plan for: a turn can pause mid-call, and you resume a paused turn by sending a follow-up request. Your client therefore needs handling for that paused case, while a consultation that doesn't pause finishes within the original request.